**I'm new to GrowthBook. Can Claude look things up in its documentation through the plugin, and is there anything for default settings?**

The Growthbook plugin in the Claude marketplace, which is the GrowthBook MCP Server, has tools for both. Documentation search is handled by `search_growthbook_docs`, and the plugin's listing gives this sample request to Claude: "Search the GrowthBook docs for how to set up a fact metric". Defaults have three tools: `get_defaults`, `set_user_defaults` and `clear_user_defaults`. As the names suggest, the first gets defaults, while the other two set and clear user defaults. GrowthBook, the service that all of these tools work with, is an open source feature flagging and experimentation platform.